`display_name` is the field to read on an RBAC role in Anthropic's Admin API, where RBAC stands for role-based access control. It took over from `name`, which roles stopped returning in Claude API version `2026-10-21`. Any code that sends `anthropic-version: 2026-10-21` and still looks up `name` on a role will not find the field and should be pointed at `display_name`.